**Exactly 20 endpoints came back; are there others?**

Twenty is the default page size when listing organization webhook endpoints (Claude API, beta), so look at `has_more`. A value of `true` means another page exists: take `last_id` from the response and send it as `after_id`. Setting `limit`, up to 100, gives larger pages. At the other extreme, `{"data": [], "has_more": false}` shows that the organization has no endpoints. The list comes from `GET /v1/organizations/webhooks`, which the Python SDK exposes as `client.beta.organization.webhooks.list()`.